**`roles/iam.workloadIdentityUser` binding for Claude apps gateway on GKE**

The role `roles/iam.workloadIdentityUser` links the Kubernetes service account `gateway`, in namespace `claude-gateway`, to the Google service account `claude-gateway@${PROJECT_ID}.iam.gserviceaccount.com`. Together with the `iam.gke.io/gcp-service-account` annotation, it lets Claude apps gateway pods inherit that Google account's credentials. Workload Identity must already be enabled on the cluster and its node pools. The Google Cloud example deployment creates the namespace and account, grants the role, then annotates:

```bash
kubectl create namespace claude-gateway
kubectl create serviceaccount gateway -n claude-gateway

gcloud iam service-accounts add-iam-policy-binding \
  "claude-gateway@${PROJECT_ID}.iam.gserviceaccount.com" \
  --role roles/iam.workloadIdentityUser \
  --member "serviceAccount:${PROJECT_ID}.svc.id.goog[claude-gateway/gateway]"

kubectl annotate serviceaccount gateway -n claude-gateway \
  iam.gke.io/gcp-service-account="claude-gateway@${PROJECT_ID}.iam.gserviceaccount.com"
```